Before a host application renders an interface supplied by a Model Context Protocol (MCP) server, it can inspect the HTML. That matters because the server may not be trusted. The opportunity for review exists because MCP Apps has servers declare their UI ahead of time under the `ui://` URI scheme. SEP-1865 (created 2025-11-21, Final status, reflecting the design as accepted) calls this security mitigation predeclared templates.